**Design review question: scalability is our top criterion for Claude ticket routing. Which integration wins, and what do we give up?**

On web scalability, the push-based approach comes out ahead. Push-based means the support ticket system sends a webhook event to your routing service, which classifies the intent and routes the ticket. The other option, pull-based, has your code fetch the latest tickets on a schedule; it is easier to implement but is the less web-scalable of the two. What you accept in exchange for the webhook design is a public endpoint, which you have to expose. Before the review signs off, confirm that your ticketing system offers the APIs that webhook delivery relies on, since those APIs determine the choice.